CLUE, Anthropic's Claude-powered detection and response platform, delivered 5-10x time savings compared to manual triage, by Anthropic's own report. The figure is based on 30 days of usage. A footnote in Anthropic's article about the platform states that the results were generated using Claude Sonnet and Opus models. The name CLUE stands for Claude Looks Up Evidence, and the platform was built by Anthropic's Detection Platform Engineering team.